The `measured` label marks a savings ceiling in a Claude API cost optimization that rests on usage and cost reports. A ceiling is the most that one cost lever could save. When those reports are available, each ceiling is quoted as a dollar range and carries this label. Weaker data does not earn it: app-side usage logs or a reported bill total lead to a percentage of the bill, and a pure code read leads to relative buckets.